A data scientist named Hana is starting a Python notebook for an agent that has to weigh hiring plans against cash on hand. Her first cell is still empty: she is unsure what to import and which model suits work that involves a lot of planning.

The Claude Cookbook tutorial "The chief of staff agent" (September 12, 2025) answers both questions for the Python Claude Agent SDK. It imports two classes: `ClaudeAgentOptions`, which holds the agent's configuration, and `ClaudeSDKClient`, which runs the agent. It then stores the model ID in one constant used throughout the notebook, picking Opus 5.5 for its superior planning and reasoning capabilities.

```python
from claude_agent_sdk import ClaudeAgentOptions, ClaudeSDKClient

MODEL = "claude-opus-5-5"
```

Hana passes the constant as `model=MODEL` each time she creates `ClaudeAgentOptions`.